"Is this generally released, and which contract covers it?" The question comes from the product manager of a flight-rebooking assistant built on Claude. She keeps a launch checklist where every dependency gets a maturity label and a governing agreement, and the row for the option that writes model data to the company's own cloud bucket is still blank.

That option is customer-owned storage, a part of Enterprise Frontier Safeguards (EFS). The maturity label is beta, because Enterprise Frontier Safeguards is in beta. The governing agreement is whatever agreement the company has with Anthropic. Examples of such agreements are the Internal use only terms, the Commercial Terms of Service at https://www.anthropic.com/legal/commercial-terms, and the Service Specific Terms at https://www.anthropic.com/legal/service-specific-terms. The developer fills in "beta" and points the product manager to the company's own agreement with Anthropic for the second column.